A developer at a bicycle manufacturer exports security sign-offs for the company's Claude organization into a review document. An administrator remembers typing an explanation while signing off, yet the "reason" column is empty in every row.

These sign-offs are attestations, people's recorded statements about controls on the Security posture page in claude.ai. The page can ask a question when someone attests, and it sometimes requires an answer. It stores the answer with the attestation as its comment, up to 2,000 characters.

The Compliance API does not return that text. An Activity Feed activity never includes the comment and never shows that one exists. The current-results endpoint returns no comments either. The developer should drop the column, and his export should not treat a missing comment as evidence that the administrator wrote nothing.